**Does Anthropic's financial-services repo have anything for starting coverage on a stock?**

Yes. Anthropic's GitHub repository anthropics/financial-services, titled Claude for Financial Services, includes an `initiate` command in its equity-research vertical plugin. Vertical plugins in that repository bundle skills, slash commands and data connectors by financial-services vertical. The command is defined in `plugins/vertical-plugins/equity-research/commands/initiate.md`, and its frontmatter describes it this way:

```yaml
---
description: Create an initiating coverage report
argument-hint: "[company ticker]"
---
```

The repository's README says its agents draft analyst work product, such as research notes, for review by a qualified professional. It adds that they do not make investment recommendations and that every output is staged for human sign-off.